A Claude for Government tenant administrator who can open the admin portal but can't use Claude may have an account that belongs to no organization. The tenant's first administrator starts out this way, as does an administrator who was added by email address. Covering that person's directory group won't fix it, because provisioning rules, the SCIM group-based routing rules, leave accounts in no organization unplaced.